To turn a plugin stored on your Claude account into files that can be submitted to Anthropic's directory, you need a downloadable zip of its folder. Claude produces that zip on request. Open the original conversation in claude.ai or the Claude desktop app, the one where Create with Claude built the plugin, and ask for it "as a plugin folder I can push to GitHub for the directory". Then download the zip that comes back. This is the first step of submission, ahead of checking the contents and pushing to GitHub.